A podcast network's developer is debugging a script that relabels Claude projects by show. He wants a record, outside his own logs, of which runs actually altered something.

The organization's Compliance API Activity Feed holds that record. With project tags in the Claude Admin API (beta, header `ce-project-tags-2026-10-09`), each request that changes something adds one activity. Its `type` tells the two cases apart:

| Change | `type` |
| --- | --- |
| A value added to a tag key's list | `claude_project_tag_key_values_updated` |
| Tags set on or removed from a project | `claude_project_tags_updated` |

One gap matters for his debugging. A request can return a `503` error and still make the change, and the Activity Feed might then have no activity for it. A missing entry doesn't prove that nothing changed, so after a `503` he can read the current tags with `GET /projects/{claude_project_id}/tags` under `https://api.anthropic.com/v1/organizations/apps`.